A cosmetics company plans to sell under one name in the US, Japan and the EU. Its US-based trademark lawyer asks whether Claude's name check will cover the rules that each overseas market applies.

The `clearance` skill, the first-pass trademark triage in the ip-legal plugin of Anthropic's claude-for-legal repository, does not address foreign local-law bars. It gives two examples of what it leaves out: phonetic similarity standards in Japan and translation-of-foreign-equivalents in the EU. When a foreign jurisdiction is in scope, the skill goes only as far as flagging that foreign analysis is required. For this launch, with Japan and the EU listed among the jurisdictions at intake, the lawyer would see that flag from `/ip-legal:clearance` and would need to obtain the local-law analysis separately.